Breadth, depth and independence separate the three roles a user can pick when setting up Anthropic's litigation-legal plugin. Breadth belongs to the in-house lawyer, whose many matters are mostly handled by outside firms and who prepares board memos and status rollups. Depth belongs to the associate or paralegal at a firm, who drafts briefs, handles discovery, preps depositions and reviews documents on one or a few matters. Independence belongs to the solo or small-firm lawyer, paid on contingency or retainer, who does intake, triage, advice and drafting without a partner above. These descriptions come from the cold-start-interview skill in anthropics/claude-for-legal.